The Docker image of the Long-Horizon Coding Agent Demo (the archived anthropics/riv2025-long-horizon-coding-agent-demo repository) is built for `linux/arm64`, tagged `latest` and pushed to ECR. The `<ECR_URI>` placeholder is replaced with the value printed by `make show-config`. Docker logs in first with a password obtained from `aws ecr get-login-password`.

```bash
aws ecr get-login-password --region us-east-1 | docker login --username AWS --password-stdin <ECR_URI>
docker build --platform linux/arm64 -t <ECR_URI>:latest .
docker push <ECR_URI>:latest
```